"A compare-strategies discussion" is an example of the generic wording that Claude is told to use in place of a routine's trademarked name when a lesson's curriculum is unconfirmed, that is, neither named by the teacher nor detectable from an upload or link. The same restriction covers modules, unit numbers and lesson numbers, and chat messages count just as the documents do. Recognizing a routine from training is no exception. This hard rule appears in `k12-lesson-differentiation`, from Anthropic's anthropics/k12-teacher-skills repository.